# Code review: authorization server metadata for Enterprise Managed Auth

A developer is adding Enterprise Managed Auth (EMA) to a Claude connector. EMA, offered on Claude Team and Enterprise plans, has Claude trade a signed identity assertion (a JWT) for an access token so that users skip OAuth consent. The proposed RFC 8414 authorization server metadata, for the issuer `https://auth.example.com`:

```json
{
  "issuer": "https://auth.example.com",
  "token_endpoint": "https://login.example.net/token",
  "grant_types_supported": [
    "authorization_code",
    "refresh_token"
  ]
}
```

**Comment 1: the grant is missing.** The token endpoint has to accept `urn:ietf:params:oauth:grant-type:jwt-bearer`, and the metadata has to list it in `grant_types_supported`. The ID-JAG grant profile also belongs in `authorization_grant_profiles_supported`.

**Comment 2: the token endpoint is on another domain.** EMA requires `token_endpoint` to share a registrable domain with `issuer`. Different subdomains are fine: `https://api.example.com/token` is valid for the issuer `https://www.example.com`. An `example.net` endpoint under an `example.com` issuer is not.

**Comment 3: confirm `issuer`, then freeze it.** The value must match the URL that Claude fetched the metadata from, as RFC 8414 section 3.3 describes. Settle the exact string before customers set up. Any later edit, even adding or removing a trailing slash, stops Claude-issued sign-ins (those where Claude signs the assertion itself) for customers who are already configured.

The revised document:

```json
{
  "issuer": "https://auth.example.com",
  "token_endpoint": "https://auth.example.com/token",
  "grant_types_supported": [
    "authorization_code",
    "refresh_token",
    "urn:ietf:params:oauth:grant-type:jwt-bearer"
  ],
  "authorization_grant_profiles_supported": [
    "urn:ietf:params:oauth:grant-profile:id-jag"
  ]
}
```